**A switch that didn't change anything in Slack**

Kenji manages his organization's claude.ai admin settings and turned off the web search capability there. The next morning a colleague shows him a Slack thread in which Claude has just searched the web and cited its results. Kenji wonders whether his change failed to save.

The thread is no sign of a failed save. The web search capability setting in an organization's claude.ai admin settings governs claude.ai chat. It doesn't govern sessions of Claude Tag, the Claude that people message in Slack, and that is true both in channels and in direct messages.

Turning the setting on isn't a remedy for Slack problems either. If Claude reports that it can't reach a host from a channel in an Anthropic-hosted environment, the fix is to give the channel an environment that allows the host, or, for requests that go through Agent Proxy, the sandbox's network boundary, to add a domain entry.